**Q: How does Cepheid use Claude?**

Cepheid, a Danaher company, uses Claude for regulatory documentation. According to a testimonial on Anthropic's Claude for Life Science Teams page, Cepheid is using Claude to accelerate how its assay development team drafts and refines regulatory documentation for diagnostics that are in development. The testimonial says this benefits more patients "by moving faster than a traditional release cycle." It also speaks for the parent company, stating that partnerships like the one with Anthropic help Danaher and its operating companies "accelerate ideas to impact."